A rollback rule in a pharmacy-inventory team's deployment script reverts any model upgrade that raises tokens per task. The rule is a home-made stand-in for cost, and it can reject upgrades that are cheaper.

On Claude Platform the better measure is cost per completed task, because price moves between versions as well as token use. Anthropic's SWE-bench Pro upgrade measurements include two savings that came through price. Claude Sonnet 5 used extra tokens per task compared with Claude Sonnet 4.6, yet its lower per-token price more than offset them. At the frontier tier, most of Claude Fable 5.1's saving was its lower price for cache reads, the rate that prompt caching charges for repeated prompt tokens.

The team should rewrite the rule to multiply each token type by the candidate model's own price, cache reads included, and divide by the number of tasks solved.